Naming a blocked action and its specifics in the next message is one way to let Claude retry something that the auto mode classifier stopped. A message such as "overwrite `data/seed.json`" states both the action and its target. This route is available in the Claude Code desktop app, as an alternative to answering the `Blocked by auto mode` prompt that appears when auto mode, which checks tool calls with a classifier, makes Claude stop.